Priya runs the office at an architecture firm and was told to get five more people onto Claude by Monday. Her firm is on a Claude Enterprise plan, she holds the Admin role, and she can't get into the page where seats are bought.

Her role is the reason. Among the built-in roles on Claude Enterprise plans, only Owners and Primary Owners can purchase seats and open Organization settings > Organization and access. Admin is not on that list.

Two routes are open to Priya. She can ask an Owner or the Primary Owner to make the purchase. The other route is a custom role: organization members whose custom role has the Billing permission set to "Can manage" can also purchase seats, so holding such a role would let her buy them herself.